**When a PayPal refund counts as a discrepancy**

A refund is a discrepancy against the QuickBooks register in one case only: QuickBooks holds no credit that corresponds to it. Otherwise the negative amount should simply offset the sale it reverses. This rule for PayPal data comes from the month-end-prep skill's settlements reference in Anthropic's Small Business plugin, which recognizes refunds as negative entries whose `transaction_type` is `T1107` or `T1114`.